**Seeing what happened during an odd run**

A bakery's production-planning assistant doubled the rye order one morning. The developer's home-made `print` statements show only the final answer, and he wants to inspect the run itself. Each Claude Managed Agents session has a trace that can be opened at a URL built from the session's ID.

In Python, where `session` is the object returned by `client.beta.sessions.create`:

```python
print(f"Trace: https://platform.claude.com/workspaces/default/agents/sessions/{session.id}")
```

The segment `default` in that path stands for the Default workspace. If the API key belongs to any other workspace, that workspace's ID replaces it:

```python
workspace = "default"  # or your workspace ID
print(f"Trace: https://platform.claude.com/workspaces/{workspace}/agents/sessions/{session.id}")
```

Printing this line right after each session is created leaves the developer a link for every planning run, including the next surprising one.